Building an n8n automation and checking it are both possible from inside Claude, with one tool for creation, one for validation and two for testing. Testing is handled by `test_workflow` and `prepare_test_pin_data`, validation by `validate_workflow`, and creation from code by `create_workflow_from_code`. The four are part of the n8n plugin, found in the Claude marketplace at claude.com/marketplace/plugins/n8n, whose listing says users can "create and test automations".